**Contents of the Google Merchant Center by Markifact plugin**

The Google Merchant Center by Markifact plugin for Claude includes one connector and seven skills. The connector is named Markifact and connects to api.markifact.com. The skills, each meant for a particular kind of task, are:

- getting-started
- google-merchant-center
- google-merchant-center-audit
- google-merchant-center-disapprovals
- google-merchant-center-products
- google-merchant-center-promotions-shipping
- google-merchant-center-reports

The first covers onboarding, and the other six cover Google Merchant Center work through Markifact.